**`anthropic.NotFoundError` and `anthropic.BadRequestError` on message threads**

In the Python SDK, these are the two exceptions to catch around a call that continues a Claude API message thread (beta). Re-raise unless `error.details.error_code` is one of the three lost-thread codes; otherwise resend the whole conversation on a new thread. That requires a client-side copy of the system prompt and full history. `timed_stream` is a Claude Cookbook helper that streams the request.

```python
THREADS = "message-threads-2026-08-12"
LOST = ("thread_not_found", "thread_already_continued", "thread_continue_in_flight")
whole = {"system": system, "messages": history, "thread": {"type": "create"}}  # plus model settings
try:
    m, marks = timed_stream(betas=[THREADS], **request)
except (anthropic.NotFoundError, anthropic.BadRequestError) as e:
    details = e.body.get("error", {}).get("details") if isinstance(e.body, dict) else None
    if (details or {}).get("error_code") not in LOST:
        raise
    m, marks = timed_stream(betas=[THREADS], **whole)
```